# Decision guide: which workspace and user profile for an end customer's Claude requests

Platforms that serve Claude to end customers can't offer Enterprise Frontier Safeguards (EFS) to everyone, so the EFS eligibility rules also cover how to serve customers who lack it. Two terms matter here. A *user profile* represents the customer on Claude Platform, and a *mark* is the platform's statement that the customer is eligible.

**Is the customer ineligible, or getting neither EFS nor zero data retention (ZDR) from you?** Create a user profile if none exists, and leave it unmarked. Their requests carry that profile's ID and travel through the workspace without EFS.

**Is the customer getting ZDR instead of EFS?** ZDR relies on the same mark but has separate terms and a separate workspace.

**Does the customer serve Claude to customers of their own?** Split the traffic across two user profiles and record which profile serves which purpose:

| Traffic | Workspace | User profile |
| --- | --- | --- |
| The eligible customer's internal use | EFS on | One set up by the onboarding steps for internal use only |
| The customer's own customers | Without EFS | The other profile |

All of the downstream customers in the second row count together as a single customer without EFS.

**Could a customer without EFS use the EFS workspace anyway?** Never. EFS covers every request in a workspace where it is on, and the safety data for those requests goes to your bucket. A customer who is already on EFS is a different case, handled by the procedure for moving a customer's traffic off EFS.